**Getting a deck's content out as markdown**

Pulling the content out of a PowerPoint deck or a `.potx` template takes a single command in Anthropic's `pptx` skill (anthropics/skills on GitHub). The result is markdown, divided into one block per slide by `<!-- Slide number: N -->` markers. Within it are titles, text, tables, speaker notes, alt text for pictures and the data behind charts. Full data is not returned for scatter or bubble charts, which are reported by series name only. The script that does this is `scripts/slide_text.py`.

```
python scripts/slide_text.py deck.pptx
```